Last week Sofia, an administrator at an insurance broker, edited the address that Okta sends at login. Her analysts are still locked out of Claude, because she changed only one of two settings.

An Okta SSO/SCIM email mismatch on a Claude Enterprise plan, or a Console organization using SCIM provisioning, is fixed by updating both mappings. The safest field is `user.email`, which holds Okta's canonical email address.

For SCIM provisioning, Sofia changes the email (or `userName`) source to `user.email` in Provisioning → To App → Attribute Mappings. For single sign-on (SSO) with SAML, she sets the email attribute value to `user.email` in Sign On → SAML Settings → Attribute Statements. For OIDC, she maps the email claim to it in Sign On → OpenID Connect ID Token → Claims. She clicks "Save," verifies everyone's email field is populated, and runs a full sync, since an incremental one won't update existing records.